**Q: A colleague told me Claude message batches always finish in about half a minute. Can I build a timeout around that?**

That figure matches one example run and is not a guarantee. In the Claude Cookbook's Message Batches API tutorial of October 8, 2024, a batch of four mixed requests was created at 00:23:58 UTC and ended at 00:24:27 UTC, about 29 seconds later. Six polls returned `in_progress` before the seventh returned `ended`. Batches process asynchronously, and the tutorial's code doesn't assume a duration. It calls `client.beta.messages.batches.retrieve(batch_id)` from the Anthropic Python SDK's beta namespace every 5 seconds and reads results only when `processing_status` is `"ended"`.